**Finding federation issuers and rules in the Go SDK**

The endpoints /v1/organizations/federation_issuers and /v1/organizations/federation_rules hold an organization's federation issuers and federation rules. With the Anthropic Go SDK, either kind can be created, fetched, updated, listed and archived through `New`, `Get`, `Update`, `List` and `Archive`. A developer looking for `Delete` will find `Archive` in its place on both. These beta methods live on the sub-services `Issuers` and `Rules`, whose shared parent is `client.Beta.Organization.Federation`.

```go
// issuerParams: anthropic.BetaOrganizationFederationIssuerListParams
issuers, err := client.Beta.Organization.Federation.Issuers.List(ctx, issuerParams)

// ruleParams: anthropic.BetaOrganizationFederationRuleListParams
rules, err := client.Beta.Organization.Federation.Rules.List(ctx, ruleParams)
```